A logistics company is building an agent that reconciles shipping manifests by running scripts and editing files. The platform team already operates its own containers and databases, and it wants the agent's machinery to run on that infrastructure too.

Self-hosted Claude Managed Agents fits this arrangement. The team runs three things itself: the server, the server's database, and the sandboxes. Programs called workers link the server to the sandboxes. A worker takes work from the server and runs the agent's shell and file tools inside a sandbox, so the reconciliation scripts execute in an environment that the team operates.

The model calls are a separate matter. The server sends them to its inference provider, the service that answers model calls, which by default is the Claude API. Access to self-hosted Claude Managed Agents is requested through the company's Anthropic account team.